Working Groups (WGs) and Interest Groups (IGs) are groups within the Model Context Protocol (MCP) project, and joining one is a way to get involved. Two starting points exist for a newcomer: the Working and Interest Groups page in the MCP documentation, and the community channels. Working Groups named on the roadmap last updated 2026-11-16 include the SDK WG and the File Uploads WG, along with the Agent Identity WG and Core Primitives WG, which are forming during that roadmap period.